In a genealogy assistant, Claude reads family letters and writes a memory store of names, dates and relationships, and test questions are then answered from that store. The developer is about to reword the memory-writing prompt and has no idea how much the score drifts when nothing changes at all.

The `/claude-api hillclimb` workflow, which tunes a Claude app round by round against a fixed eval, finds that figure before round 1 whenever the scored artifact is generated by the prompt being tuned:

1. Leave the prompt unchanged.
2. Rebuild the baseline memory store two or three times.
3. Score every build in the same way.

The spread across those no-change rebuilds is the noise floor for a single edit. A reworded prompt's effect has to exceed that spread before it counts. Repeating the questions against one store can't substitute for rebuilding.